**Q: I always thought MCP was one-way: servers supply things and clients just consume them. Is that the whole picture?**

That covers only half of it. Model Context Protocol (MCP) clients do make use of the context that servers provide, but clients can also provide features to servers. These client features let server authors build richer interactions.

Elicitation is one such feature. With it, a server can request specific information from the user during an interaction. A travel booking server, for example, can ask which airplane seat or room type the user prefers before it finalizes a booking. The server makes the request, and the client presents it to the user and passes the answer back to the server.